An insurance quoting service runs on the Claude API today, but a large customer wants it deployed through that customer's own cloud vendor. The service depends on Claude asking for several lookups in one reply, and the lead engineer worries that this ability is experimental or missing elsewhere.

That ability is parallel tool use, in which a single Claude response can carry several `tool_use` blocks, each requesting a tool call. It is marked stable on all of these platforms:

- Claude API
- Amazon Bedrock
- Amazon Bedrock (bedrock-runtime)
- Claude Platform on AWS
- Claude Models on Google Cloud (Anthropic managed)
- Claude Models on Google Cloud (Google managed)
- Microsoft Foundry

Whether the customer picks Amazon, Google or Microsoft, the engineer can plan on parallel tool use being a stable feature there. The quoting service still needs code that answers every tool call in a turn.